**Which model answers when you speak to Claude**

If Opus was the last model used in a text chat in the Claude apps, a spoken conversation begins with Opus and moves automatically to its latest generation; Sonnet and Haiku follow the same pattern. The subscription plan determines which models can be used, and Claude Fable is currently excluded. Sharing models with text chat means difficult questions can be asked aloud, not only quick ones. This is how voice mode selects its starting model.